**Short Claude reply, clean stream close, nothing in the error logs. Refused or just brief?**

How do I tell the two apart when streaming?

**Answer:** Read the stop reason after the last event. When a safety classifier stops a Claude API response mid-stream, the result is called a streaming refusal, and it closes the stream the same way a normal response does. No error event is sent, which is why your logs are empty. The stop reason isn't known earlier either, since it comes only at the end. In the Messages API, a refused response finishes with `stop_reason` set to `"refusal"`, so your handler should test that value every time a stream completes instead of waiting for a failure.